**What to export before moving a personal Claude account into Claude Enterprise**

Conversations and projects can follow a member from a personal Claude account into a company's Claude Enterprise organization during a domain claim, but one kind of work stays behind under both the migrate and start-fresh options. Since the personal account is deactivated in every case, saving that work has to happen before the migration. The items to export are custom skills, which a personal-account migration leaves out.